**Q: I always approved things in Cowork by tapping Enter or a number key. Now nothing happens. Bug?**

It's an intended change. For third-party deployments, where Claude Desktop is deployed with a third-party provider, v18.35363.2 (2026-12-04) changed the keyboard shortcuts on most approval cards in Cowork, the cards where Claude asks for your permission. The shortcuts became:

- Ctrl+Enter, or Cmd+Enter on macOS: allow once
- Esc: decline

Enter by itself and the number keys stopped being shortcuts on those cards, which explains why your key presses do nothing. The change covered most approval cards in Cowork rather than all of them, so an individual card may behave differently.